**Why am I getting 400 `user_profile_required` when I try to bill a customer?**

*I'm new to Claude Platform linked billing. My request sets `bill_to: "user_profile"` inside `billing_policy` so that my customer's Claude organization pays, but the Claude API rejects it. What's missing?*

The API doesn't know which customer to charge. In linked billing, which is in beta, a request that sets `bill_to: "user_profile"` has to identify the customer by sending their user profile ID in the `anthropic-user-profile-id` header. Leave the header out and you get `400 user_profile_required`. Add it with the ID of the customer's profile and resend. One exception applies: a request that authenticates with the customer's own access token doesn't need that header.